`sandbox` is the Claude Code settings object that isolates the Bash commands Claude runs from your filesystem and network. Its `enabled` key turns the sandbox on. Three sub-objects, `filesystem`, `network`, and `credentials`, then narrow or widen what sandboxed commands can touch. The sandbox runs on macOS, Linux, and WSL2. You can place the object in user, project, local, or managed settings. By default it is unset, which leaves `enabled` at `false`.